Automatic continue in Claude Code (v2.1.234 or later) resumes a task after a claude.ai usage limit resets, but it doesn't change how permissions work. In the continued task Claude Code still asks for permissions as usual, so the work can stop on a permission prompt while you are away. Should the task hit the usage limit again, the wait starts again.